**`config.py` loads once**

`config.py` in Anthropic's Python Agent SDK workshop (anthropics/agent-sdk-workshop) is read a single time, at startup, and is not hot-reloaded. Edits made while the agent is running therefore have no effect on that run. After each config change, press Ctrl-C to exit the agent and then start it again:

```bash
./workshop demo
```